To have Claude Code refuse an action whenever it would normally stop and ask for permission, set the permission mode to `dontAsk`. Would-be prompts turn into automatic denials. The mode has limits where installed mods are concerned. Some calls that it would deny can still be approved by a mod, and tool calls made by a mod itself are something `dontAsk` shouldn't be trusted to block.